**How do I keep track of what changed in the email-agent demo, and do its version numbers follow any convention?**

The email-agent demo in the anthropics/claude-agent-sdk-demos repository keeps a changelog in which all notable changes to the project are documented. Its layout is based on Keep a Changelog 1.0.0, a convention for writing change histories (https://keepachangelog.com/en/1.0.0/). For version numbers, the project adheres to Semantic Versioning 2.0.0 (https://semver.org/spec/v2.0.0.html).

Be careful not to mix up the numbers. The 1.0.0 and 2.0.0 above are versions of those two conventions. The demo's own releases are numbered separately: its initial release was version 1.0.0, dated 2025-08-01, and changes not yet assigned to a release appear under an "Unreleased" heading.